**Whether older Grafana routes still work**

Calls to Grafana's older routes keep working on current Grafana Cloud and on self-hosted instances, even though Grafana 13 begins flagging them as legacy. The preferred alternative is a set of Kubernetes-style resource APIs under `/apis/<group>.grafana.app/...`. The flagged routes are those under `/api/`, the home of most paths in an API that grew organically and lacks consistent versioning. That account comes from the grafana-api skill's endpoint reference in Anthropic's claude-tag-plugins repository, which states that the legacy routes are not being disabled.